The D&A (depreciation and amortization) schedule in the 3-statement-model skill's formula reference, from Anthropic's anthropics/financial-services repository, keeps two separate roll-forwards for property, plant and equipment (PP&E). Gross PP&E grows with capital expenditure (CapEx), accumulated depreciation grows with depreciation expense, and the net balance is the difference between them.

```
Beginning PP&E (Gross)
+ CapEx
= Ending PP&E (Gross)

Beginning Accumulated Depreciation
+ Depreciation Expense
= Ending Accumulated Depreciation

PP&E (Net) = Gross PP&E - Accumulated Depreciation
```